An associate at an investment firm is asked whether any company selling app-building tools to non-programmers has turned interest into subscription income. One data point comes from Replit, the agentic software creation platform that uses Claude on Google Cloud's Agent Platform. According to Anthropic's Replit case study, Replit grew its annual recurring revenue from $1M to $240M as its AI-native platform scaled. The figure appears among the results that Replit achieved with Claude, next to the building of Agent 4, its AI agent for creating applications. In her memo the associate can record $1M as the starting point and $240M as the level reached, and she should attribute both numbers to Anthropic's customer case study of Replit.